A board-game publisher has a tool that drafts rulebooks. Each job states what the finished rulebook must satisfy. Today a serverless function opens the agent's conversation and then makes a second request carrying that target, and when the function times out between the two, the job sits there doing nothing.

Claude Managed Agents can take the target in the session create call itself. The event for an outcome-driven session is `user.define_outcome`, and it is one of the two event types allowed in `initial_events`, the array of events sent when a session is created. Placing it there replaces the create-then-send sequence with a single call, and the session is created directly in `running`.

Two conditions apply. The list may hold only one `user.define_outcome`, and that event must include its `rubric`. Breaking either rule returns a 400, and no session is created.